`network.deniedDomains` in Anthropic Sandbox Runtime (srt) is an array of domains that sandboxed processes are refused. It is checked first and takes precedence over `network.allowedDomains`, the list of permitted domains. Entries accept the same optional `:port` suffix that allowed entries do. A bare `*`, or a form such as `*:22`, is accepted for deny-all.

```json
{
  "network": {
    "allowedDomains": ["github.com", "*.github.com"],
    "deniedDomains": ["malicious.com", "*:22"]
  }
}
```